**Q: I'm new to the User Profiles API and keep seeing something about an "enrollment URL." What does it do, and how do I make one?**

An enrollment URL is a link meant for your end customer. It sends the customer that a user profile represents to the Verification Portal from Claude Platform on AWS. In the beta User Profiles API, documented on platform.claude.com, you create the link with the Create Enrollment URL endpoint:

```
POST /v1/user_profiles/{user_profile_id}/enrollment_url
```

The path contains the ID of a user profile, the record that your platform creates when it registers an end customer, so the link is made for that particular profile's customer.